Crop advisories for an agricultural cooperative are generated through Claude Platform on AWS. The cooperative's developer has been asked to hold the safety-monitoring data in the co-op's own cloud account, and is filling in a design doc with two blanks: which storage service, and which key service.

Enterprise Frontier Safeguards (EFS), in beta, fits the request. It gives eligible organizations Zero Data Retention: Anthropic doesn't retain prompts and responses, and Sealed Safety Data (those prompts, responses and model reasoning, encrypted in Anthropic's format) goes to customer-owned storage.

On Claude Platform on AWS, both blanks take AWS answers. The customer-owned bucket is an Amazon S3 bucket, the one provider supported there. Customer-managed encryption keys are available through AWS KMS. Before attaching such a key, the developer should check what it turns off, because attaching it disables some features and is permanent.